# Which ID comes first: workspace service accounts and RBAC groups in the Anthropic TypeScript SDK

Several organization resources in the Anthropic TypeScript SDK follow one pattern. Methods that act on a nested collection take the parent's ID first, and methods that act on one item in the collection take the item's ID first. In the signatures below, `{ ...params }` stands for the parameters object.

The service accounts of a workspace live under `client.organization.workspaces.serviceAccounts`. Its two collection methods begin with the workspace ID and share the path /v1/organizations/workspaces/{workspace_id}/service_accounts. `list(workspaceID, { ...params })` sends a GET and returns `ServiceAccountWorkspaceMembersPageCursor`, while `add(workspaceID, { ...params })` sends a POST and returns `ServiceAccountWorkspaceMember`.

The single-item methods switch to the service account ID. `retrieve` (GET), `update` (POST) and `remove` (DELETE) all have the form `(serviceAccountID, { ...params })` and address /v1/organizations/workspaces/{workspace_id}/service_accounts/{service_account_id}. The first two return `ServiceAccountWorkspaceMember`, and `remove` returns `ServiceAccountRemoveResponse`.

Members of an RBAC (role-based access control) group split the same way under `client.organization.rbacGroups.members`. Both `list(rbacGroupID, { ...params })` and `add(rbacGroupID, { ...params })` use /v1/organizations/rbac_groups/{rbac_group_id}/members, by GET and POST, and they return `RBACGroupMembersPageCursor` and `RBACGroupMember`. Removal is `remove(userID, { ...params })`, a DELETE on /v1/organizations/rbac_groups/{rbac_group_id}/members/{user_id} that returns `DeletedRBACGroupMember`.

The group itself has only one ID in its path, /v1/organizations/rbac_groups/{rbac_group_id}. On `client.organization.rbacGroups`, `retrieve(rbacGroupID)` is a GET and `update(rbacGroupID, { ...params })` is a POST, each returning `RBACGroup`. `delete(rbacGroupID)` is a DELETE that returns `DeletedRBACGroup`.